**I'm writing tests for our response parser ahead of the jump from Claude Haiku 3.5 to Claude Haiku 5.5. Are there any ways a response can end that I should add cases for?**

Add two. A Messages API response reports why it ended in its `stop_reason` field, and code moving from Claude Haiku 3.5 or Claude Haiku 3 to Claude Haiku 5.5 should handle `model_context_window_exceeded` and `refusal`. Write a test for each value so neither falls through to a default branch by accident.

While you're there, test `max_tokens` too. Adaptive thinking is on by default for Claude Haiku 5.5 and counts toward the limit, so a request with a small limit can stop with `stop_reason: "max_tokens"` before producing any text.